**Grouping sentences by how related they are**

The most relevant chunks (pieces of a document) for RAG (Retrieval Augmented Generation) on the Claude API come from working with meaning. Text is first broken into sentences. Natural language processing then judges how closely each sentence relates to the next, and related sentences are gathered into one piece. The price is heavy computation and an implementation more complex than other strategies need. This approach, the most sophisticated one, is called semantic-based chunking.